**Is there any reason to keep the return value when I attach a file to a Managed Agents session in Go? I already have the file ID, so I planned to discard it.**

Keep it if you might remove that file from the session later. In the Anthropic Go SDK, the beta call `client.Beta.Sessions.Resources.Add` returns a session resource, and that object carries its own ID with the prefix `sesrsc_`. Detaching takes this resource ID. The file ID is not the value to pass there.

```go
resource, err := client.Beta.Sessions.Resources.Add(ctx, session.ID, anthropic.BetaSessionResourceAddParams{
    BetaManagedAgentsFileResourceParams: anthropic.BetaManagedAgentsFileResourceParams{
        FileID: file.ID,
    },
})
if err != nil {
    panic(err)
}
fmt.Println(resource.ID) // "sesrsc_01ABC..."
```

So two identifiers are in play: `file.ID` names the upload, and `resource.ID` is what `client.Beta.Sessions.Resources.Delete` receives when you detach it from the session.